January 31, 2025 is the date on which one federal sanctions feed lost its RSS version. Pushed updates on designations, general licenses and FAQs are instead supported by email, through a GovDelivery subscription under the code USTREAS, and the web page keeps a list that can be browsed. The reg-feed-watcher catalog in Anthropic's regulatory-legal plugin, with URLs verified as of May 2026, marks the entry ⚠️ for this reason. The entry is OFAC Recent Actions, `https://ofac.treasury.gov/recent-actions`.